A merchandising lead at a home goods chain worries that an AI adjusting one product page will have no idea how that item relates to the return policy, the buying guides or the checkout options elsewhere on the site. Netomi addresses this with its digital world model, which Founder and CEO Puneet Mehta describes as the second of three technologies behind the company's Agentic Digital Experience (ADX) product, software that adapts a brand's whole website to each customer as they browse. The digital world model is a structured graph. It holds the brand's products, content, policies, and actions, along with the relationships between them. Because those connections are mapped, every page and every interaction is understood in the context of the whole brand. The other two technologies are a stream-based agentic runtime and primed reasoning.